**Q: Release checklist for a Zoom Contact Center SDK integration. Which flows do I test?**

Four flows should be validated on every release, according to the Contact Center versioning reference in the partner-built Zoom plugin from Anthropic's knowledge-work-plugins repository:

- launch/init
- engagement events
- channel open/close
- rejoin (mobile)

Rejoin is the only item that the reference marks for a specific platform, and that platform is mobile. This per-release validation is the third step of the reference's practical version policy. The first two steps are tracking the SDK version in runtime telemetry and maintaining a scheduled upgrade cadence.